A weather-data startup calls Claude through a Claude Console (Claude Platform) organization. Its founder saw a friend's admin tool that sorts employees into teams and manages spending caps, and asks the developer to build the same thing on the startup's account.

The friend's tool depends on Admin API endpoints that exist only for Claude Enterprise (claude.ai) organizations. A Claude Console organization cannot use any of these:

- Groups
- Custom roles (read-only even on Claude Enterprise)
- Plugins
- Project tags (beta)
- Claude Tag (beta)
- Claude Academy enrollments (also unavailable to Enterprise organizations with HIPAA readiness enabled)
- Spend limits

The startup's tool should be planned around what Claude Console does get: members, invites, workspaces, API keys, rate limits, the IP allowlist in beta, and reports from the Usage and Cost Analytics API.